**Looking up RBAC roles from Python**

Role-based access control (RBAC) roles can be read with the Anthropic Python SDK, but its methods include none for creating, updating or deleting a role. An organization's roles come from GET /v1/organizations/rbac_roles as a `SyncPageCursor[BetaRBACRole]`, and one role comes from GET /v1/organizations/rbac_roles/{rbac_role_id} as a `BetaRBACRole`. The beta methods behind those two requests are `client.beta.organization.rbac_roles.list(**params)` and `client.beta.organization.rbac_roles.retrieve(rbac_role_id)`.

```python
# client: an SDK client; params: request parameters
all_roles = client.beta.organization.rbac_roles.list(**params)         # SyncPageCursor[BetaRBACRole]
one_role = client.beta.organization.rbac_roles.retrieve(rbac_role_id)  # BetaRBACRole
```